**If I leave `max_uses` off the advisor tool, is there some hidden default like 5? And what does hitting a limit look like?**

There is no hidden number: `max_uses` is unlimited unless you set it. In the Messages API's beta advisor tool, this integer is the most times the executor (the model doing the task) can consult the advisor model within one turn.

```json
{
  "type": "advisor_20260301",
  "name": "advisor",
  "model": "claude-opus-5-6",
  "max_uses": 3
}
```

With this definition, a fourth call in the same turn returns a result whose content is an `advisor_tool_result_error` with `error_code: "max_uses_exceeded"`. The request does not fail, and the executor carries on without more advice. One exception: when a turn is resumed with a resumption token (Resumable Messages, beta), the cap applies per request. Managed Agents has no `max_uses` option.